A photo-sharing site generates one-line captions from user descriptions, and the developer capped each reply tightly because captions are short. Since the move from Claude Haiku 4.5 to Claude Haiku 5.5, some requests come back with no caption text at all.

The cap is `max_tokens` in the Claude API request. Values that worked before remain valid on Claude Haiku 5.5, so the request is accepted. The difference is that adaptive thinking, where the model decides when and how much to reason, is on by default, and thinking tokens count toward `max_tokens`. When the limit is small, the response can stop after a `thinking` block and before any text has been written. The developer should revisit `max_tokens` and raise it so that it leaves room for both the thinking and the caption.